At a language-learning company, a curriculum agent delegates to a quiz-writing agent whose prompt another team edits often. The developer tested version 4 thoroughly and wants the curriculum agent held to it, while a glossary helper can use its latest version.

The form of each roster entry controls this in Claude Managed Agents (beta). The roster is the `subagents.predefined_agents` list in the coordinator's `multiagent` block of type `multiagent_20261001`. A bare agent ID string references the latest version of the stored agent. An agent reference, `{type: "agent", id, version?}`, pins the given `version`. Leaving `version` out of a reference still pins: it fixes whichever version is latest when the coordinator is saved. In Python:

```python
"predefined_agents": [
    glossary.id,                                            # latest version
    {"type": "agent", "id": quiz_writer.id, "version": 4},  # pinned to 4
    {"type": "agent", "id": story_writer.id},               # latest at save time
]
```